Doppel's self-healing loop begins with an outside signal, such as a customer correcting a verdict, an analyst reclassifying an alert or a new threat vector. Claude triages the signal to decide whether the gap lies in Doppel's understanding of email threats or in the pipeline itself. For gaps in understanding, Claude diagnoses the miss and proposes a detection change, and a separate Claude validator checks that it generalizes. Changes that hold up against the evals go to a person for final sign-off, then carry through to Doppel's faster models. The loop moved from Claude Opus to Claude Fable in November, per Anthropic's case study.